**My understanding is that Cerebrium Skills bundles two pieces, something for docs and one skill. Correct?**

Yes. The Claude marketplace listing for the Cerebrium Skills plugin shows two items under "What's included". The first is Cerebrium Docs, which connects to cerebrium.ai. The second is a skill named `cerebrium`, whose description begins "Use for any Cerebrium task" and goes on to list work such as deploying Python code to serverless GPU or CPU. This pairing matches the listing's summary of the plugin as "Official Cerebrium agent skills and hosted docs MCP". Although the plugin's name is plural, `cerebrium` is the one skill shown among the included items.